Sentry organizations that reject user-bound OAuth tokens expect unattended automation to use an organization-issued token, meaning an org auth token or an internal integration token that is independent of any user's session. The Sentry autofix quickstart can't present such a token to the hosted MCP server, a limitation it shares with the Sentry triage quickstart; the Claude Code Sentry plugin is not affected, as Claude Code keeps its own OAuth session. The obstacle is a header that the Anthropic vault is unable to send and that organizations don't configure: `mcp.sentry.dev` takes these tokens only as `Authorization: Sentry-Bearer <token>`.